**Keeping hidden page text away from Claude**

Text can sit in a page's raw DOM source without being rendered, and forwarding that source would hand the hidden text to the model. The way to avoid this is to extract only rendered material: either the accessibility tree, which describes the page's elements, or the text that is visible. This precaution applies to the Claude API's browser use tool, where the executor (the application code that operates the browser and returns results) decides what each page read contains.